**Decision guide: does the Visier integration for Claude fit?**

Three checks, all drawn from the Visier listing in the Claude marketplace, help a team decide whether to add the integration.

**Check 1: Is the goal a match?** The listing presents Visier as the integration to "Find people, productivity and business impact insights." A team looking for any of these three kinds of insight is asking for what the listing offers.

**Check 2: Is the data in Visier?** The integration lets users ask Vee questions about their people and work data in Visier. That is the data the listing describes as the subject of the questions, so a team should confirm that what it wants to ask about is held there.

**Check 3: Is there a Vee subscription?** The listing states that one is required. A team without a Vee subscription has not met the stated condition for using the integration, even if the first two checks pass.

**If all three pass.** The team can open claude.com/marketplace/plugins/visier and follow the "Add to Claude" link. The integration provides these eight tools, shown in the order that the listing uses:

```
search_metrics
search_analytic_objects
search_dimensions_for_metric
search_dimensions_for_analytic_object
search_filter_dimension_members
search_analytic_object_properties
aggregate_metric_values
list_analytic_object_property_values
```

Six of them are named as searches, and the final two are named for aggregating metric values and listing analytic object property values.